**Q: Why is the Inference hooks form asking me to retype every header value when I only want to change one?**

Values under **Custom request headers** are write-only. Claude Enterprise stores them encrypted and, after you save, displays only the header names, so saving any header change means entering all the values again. Keep your own copy of them.

These are static headers, 16 at most, attached to every verdict request so that your AI security server can authenticate the caller. One more edit affects them: changing the endpoint URL wipes all stored header values, which keeps your credentials from being sent to a new destination. Re-enter them after any URL change.